Two siblings run a small furniture workshop, and both want to handle supplier conversations better. One likes working through material in order over several weeks. The other would rather practise by doing and has little patience for lectures. They wonder whether one tool can serve such different tastes.

Learn with Coursera, a plugin in the Claude plugin marketplace, delivers one of four kinds of resource from Coursera's catalog: a structured course, a hands-on project, a short video, or a live roleplay session. Preferred learning format is one of the three questions it asks at the start, alongside topic and familiarity, so each sibling can state a different preference.

To use it, each one enables the Coursera connector, which the plugin requires for catalog search and content delivery, states a learning goal, and answers the format question.